Whether a contract should go through standard approval, to senior counsel or to outside counsel is a question that Claude is told to address when a Contract Lifecycle Management (CLM) system is connected via MCP. Contract type and risk level drive the approval workflow it recommends, while contract value or risk flags determine which required approvals it points out. These instructions form the CLM Routing step of `/review-contract`, the contract review skill in Anthropic's Legal Productivity Plugin.